**Before I evaluate the MeetGeek MCP Server: it sits on MeetGeek's official API, correct?**

Correct. The MeetGeek MCP Server is built on top of the official MeetGeek API, as its Claude marketplace listing states. It provides programmatic access to the meeting intelligence capabilities of MeetGeek.ai, the AI-powered meeting assistant, and it does so through a structured API interface. Those capabilities include meeting data and AI-generated insights. Since the server works through the official API, it uses a MeetGeek API key, which the user provides.